Four components make up an agent, in the view of Andrew Qu, Chief of Software at Vercel. An agent has tools; it has its initial system instructions; it has skills; and it has the interfaces through which one communicates with it, which Qu calls channels. He laid out the list to Anthropic while describing the agent-building framework Vercel was releasing, named eve.